The `xlsx` skill from the Excel demo in Anthropic's claude-agent-sdk-demos repository lists required number formats for financial models. Years are formatted as text strings, so a year reads "2024" and not "2,024". Currency uses the `$#,##0` format, and units must always be specified in headers, as in "Revenue ($mm)". Negative numbers go in parentheses, written (123) rather than -123.